Once `ca.pem`, your private certificate authority's certificate, is mounted and `SSL_CERT_FILE` is set in `.env`, the server container of self-hosted Claude Managed Agents on Docker Compose has to be recreated. Check the terminal beforehand: it must be free of proxy variables and of `ANTHROPIC_`, `CMA_`, and `SSL_CERT_` variables. Whatever `-f` options or `COMPOSE_FILE` value brought the stack up originally must be reused when you run:

```bash
docker compose up -d --force-recreate cma-server
```